Some tickets at Omar's travel booking company could be filed under two or three headings, and as quality reviewer he wants to see the alternatives weighed before a label is picked.

The improved ticket-classification prompt shown on Anthropic's coding solutions page orders its response that way, with reasoning ahead of the answer. First comes a `<classification_analysis>` section. It asks the assistant to quote the most relevant parts of the ticket, list each category and note how it relates to the ticket, give arguments for and against each category, and rank the top 3 most likely. The decision follows in this block:

```
<classification>
<category>Your chosen category goes here</category>
<reasoning>A concise summary of your reasoning for choosing this category</reasoning>
</classification>
```

Omar can read the short summary for routine tickets and check the ranked analysis for ambiguous ones.